Producing a finished deliverable out of many separate sources is one kind of moment, and it belongs to Claude Cowork. Polishing, fixing or reshaping a document that is already in progress, then reusing its context in the next document, is another kind. That second kind is handled by Claude in Microsoft 365, the add-in for Word, Excel, PowerPoint and Outlook.